**I put `"ship": "off"` under `skillOverrides` to silence Claude Code's built-in `/ship`, and my custom `/ship` still doesn't load. Why?**

That entry turns off your own command, the one named `ship`. In settings, the built-in `/ship` goes by a different name, `ship-local`. When you want to keep a custom `/ship` or `/steward` without renaming it, the first step is to remove any `skillOverrides` entry that turns off your own command, and `"ship": "off"` is exactly such an entry. Once it's gone, turn off the built-in command: use `"ship-local": "off"` under `skillOverrides` on Claude Code v2.1.333 or later, or set `CLAUDE_CODE_DISABLE_SHIP` to `"1"` on v2.1.331 or later to turn off both built-in commands. Then restart Claude Code.